**Q: allowed_domains format? Full URLs with https://? And do I list each subdomain separately?**

No to both. In the Messages API, `allowed_domains` is a field in the web search tool's entry that limits search results to the sites you name, and it takes a list. Write every item as a bare domain, leaving off `https://`. So the correct form is `csagroup.org`, not `https://csagroup.org`.

Subdomains are included with each domain you list. Naming `canada.ca` once covers its subdomains, and you don't have to add them one by one.

```json
{
  "type": "web_search_20260209",
  "name": "web_search",
  "allowed_domains": ["csagroup.org", "canada.ca"]
}
```